Two systems need attention when a secret that Claude uses from Slack gets out. At the outside service, for example the one at `billing.example.com`, revoke the secret, because it stays usable there until you do. In Claude Tag, remove the credential from the Bundle that holds it, which cuts off Claude's access through it within about a minute. The second step is a Bundle credential deletion, available in the Claude Tag API, a beta offered to Claude Enterprise organizations only. It doesn't take the place of the first step.